**Allowed to submit, but headed for refusal**

Noor's validation report for her language-tutoring plugin has one finding she hasn't fixed, labeled **Will be refused**. The form lets her continue anyway, so she assumes that the problem can't matter much.

It does matter. In the Claude plugin directory's developer portal, **Will be refused** marks the result called "Refused after you submit". Submission is allowed, but the scan, the check that runs after submission on each new commit the directory picks up, refuses the version until the problem is fixed or she wins an appeal.

This differs from a finding marked **Blocking**, which prevents submission itself. Noor has two routes: fix the problem, or appeal and win. If she fixes it before submitting, she pushes the change and selects **Re-validate** on the **Source** step to get a report for the new commit.